An online yoga studio asks Leila to build a tool that follows one chosen student's camera during a Zoom class and then ends the feed cleanly when the class is over.

Two request-and-response pairs in Zoom RTMS fit, both in the RTMS_MESSAGE_TYPE enum (the numbered message kinds) that the partner-built Zoom plugin for Claude documents. To pick up one person's camera, her client sends 28 VIDEO_SUBSCRIPTION_REQ, which subscribes to or unsubscribes from one participant video stream, and the server replies with 29 VIDEO_SUBSCRIPTION_RESP. Dropping that student uses type 28 again, because the one message type covers both actions. To finish, the client sends 21 STREAM_CLOSE_REQ, a request for graceful stream shutdown, and the server answers with 22 STREAM_CLOSE_RESP. Types 21 and 28 go from client to server, and types 22 and 29 come back from server to client.